**One EKS pod calling both AWS and the Claude API**

A pod that has an IAM role annotation and also federates to the Claude API ends up carrying two tokens. For the Workload Identity Federation exchange with Anthropic, you project a token with `audience: https://api.anthropic.com` at its own path. The other appears by itself, added by the EKS pod identity webhook because of `eks.amazonaws.com/role-arn`, with `aud: sts.amazonaws.com`, for role assumption and AWS API calls only. That one, found through `AWS_WEB_IDENTITY_TOKEN_FILE`, is the IRSA (IAM roles for service accounts) token.